**Letter to a new teammate: your first batch submission in Python**

Hi Tomás,

You asked what our submission script does before you change it. It uses Claude's Message Batches API, which runs a list of Messages API requests asynchronously. With the Anthropic Python SDK you need three imports, a client and one call:

```python
import anthropic
from anthropic.types.message_create_params import MessageCreateParamsNonStreaming
from anthropic.types.messages.batch_create_params import Request

client = anthropic.Anthropic()

message_batch = client.messages.batches.create(
    requests=[
        Request(
            custom_id="recipe-intro",
            params=MessageCreateParamsNonStreaming(
                model="claude-opus-5-6",
                max_tokens=16000,
                messages=[{"role": "user", "content": "Write an intro for a lentil soup recipe"}]
            )
        ),
        Request(
            custom_id="garden-tips",
            params=MessageCreateParamsNonStreaming(
                model="claude-opus-5-6",
                max_tokens=16000,
                messages=[{"role": "user", "content": "List tips for planting tomatoes"}]
            )
        ),
    ]
)
```

Watch the import paths, because the two types live in different modules. `Request` comes from `anthropic.types.messages.batch_create_params`, while the params type comes from `anthropic.types.message_create_params`.

You will notice that `model`, `max_tokens` and `messages` are repeated. Every `Request` holds its own Messages API parameters inside `params`, which is why a soup prompt and a gardening prompt can travel in the same call.

Choose `custom_id` values that mean something to you. When you later loop over `client.messages.batches.results(message_batch.id)`, each item has `result.custom_id`, and that label tells you whether you are holding the soup outcome or the tomato outcome.

You also mentioned wanting to watch the text appear as it is written. Batches don't offer that. A batch request can't set `stream`, and the SDK signals this in the type name `MessageCreateParamsNonStreaming`.

See you Monday,
Ines